An office manager using Claude in her browser has collected three gripes in a notebook: one unhelpful answer, one moment when Claude behaved unexpectedly on an unfamiliar site, and a problem with her account. She doesn't know where to send any of them.

Claude in Chrome has a route for each. For the unhelpful answer, she can use thumbs up/down on Claude's responses in the side panel. For the unexpected behavior, she can report suspected prompt injection, which is the report meant for cases when Claude behaves unexpectedly. For the account problem, or for any technical issue, she can contact Support.

Anthropic uses this feedback to improve Claude's browser capabilities and safety measures. Features and functionality may change based on user feedback and safety considerations.